**Q: I set `max_tokens` on my Claude API agent, yet one question with several tool calls produced more tokens than that number. Is the limit broken?**

The limit is working, but its scope is narrower than you assumed. `max_tokens` applies to one request at a time. A tool loop, in which Claude calls a tool and your code returns the result, counts as a single assistant turn however many requests it takes. The turn ends only when Claude gives its full response.

When Claude thinks and calls tools across five requests, `max_tokens` is applied five separate times, so it doesn't bound the turn's total. To give Claude a target that covers the entire turn, use a task budget.